**Where the train/test wall is enforced**

The train/test wall keeps held-out test cases away from the analysis that proposes changes in `/claude-api hillclimb`, the loop that tunes a Claude-powered app against a fixed eval. Enforcement happens at hand-off: the Analyze step passes along only the train files. Omitting test traces from disk is not the mechanism. Those traces are written like any others, since the report and the final before/after pairs depend on them.